**Decision guide: sampling parameters or Anthropic's text watermark**

Anthropic's text watermark marks text from supported Claude models as AI-generated. Developers who tune `temperature`, `top_p`, or `top_k` can use three questions to decide whether those sampling settings should stay.

**Does the application need watermarked output?** If not, the watermark calls for no change to requests or response handling. If so, continue.

**Which model does it call?** The advice about sampling parameters is written for Claude Opus 3 (model access on request), Claude Haiku 4.5, Claude Sonnet 4.5, Claude Opus 4.5, Claude Sonnet 4.6, and Claude Opus 4.6.

**Does any request set one of the three parameters?** On those six models, a non-default `temperature`, `top_p`, or `top_k` means that the output might lack the watermark. The remedy is to send none of them. Parameters added by a framework or client library count too, so check the library's settings and the request body that it sends.

Consider a writing assistant on Claude Opus 4.6 that sets a non-default `top_k` and leaves the other two parameters unset. The product owner decides that all drafts must carry the watermark. That lone `top_k` value puts the watermark at risk, so the team removes it.

Two concerns need not weigh on the choice. Carrying the watermark costs the drafts nothing in readability, quality, or meaning, and the watermark reveals nothing about the team or its organization.